# Repairing a file versus starting one: `str_replace` and `create` compared

One entry in a Messages API request gives Claude the text editor tool, shown here in Anthropic Python SDK syntax:

```python
tools=[{"type": "text_editor_20250728", "name": "str_replace_based_edit_tool"}]
```

Claude then requests file operations, called commands, and the application carries them out. Two of the commands write text in contrasting ways.

**Repair depends on what is already there.** The `str_replace` command makes a precise edit to the existing file at `path` by putting `new_str` where `old_str` was. Its hazard is the matching rule: `old_str` has to reproduce the file's text exactly, down to whitespace and indentation. Reading first supplies that text. Given the prompt "There's a syntax error in my primes.py file. Can you help me fix it?", `claude-opus-5-6` begins with `view`, the reading command, on `primes.py`. It identifies the fault in the contents that the application returns, and only then issues the edit:

```json
{
  "command": "str_replace",
  "path": "primes.py",
  "old_str": "for num in range(2, limit + 1)",
  "new_str": "for num in range(2, limit + 1):"
}
```

**A new file has nothing to match.** The `create` command needs a destination, given in `path`, and the content to write, given in `file_text`. A unit test module is a typical use:

```json
{
  "command": "create",
  "path": "test_primes.py",
  "file_text": "import unittest\nimport primes\n..."
}
```

| | `str_replace` | `create` |
|---|---|---|
| `path` refers to | the file to modify | where the new file goes |
| Text parameters | `old_str`, `new_str` | `file_text` |
| Exact-match requirement | on `old_str` | none |
| Sample task | add a missing colon | write `test_primes.py` |